**New to Claude Managed Agents here. Do I have to tell the agent "now run bash, now write a file"? And where do those commands execute?**

You describe the task and leave the tool choice to the agent. In the agent loop of Claude Managed Agents (beta), Claude reads the user's message and determines which of its tools to use. The resulting calls, such as file writes and bash commands, run inside the session's sandbox, which is built from your environment configuration.

Take an agent on `claude-opus-5-6` with the prebuilt `agent_toolset_20260401` tools. Asked for a Python script that saves the first 20 Fibonacci numbers to a file, it writes the script, runs it in the sandbox, and verifies that the output file was created.